A workout-planning app on the Claude API must not cost more per plan than it does today, so its developer has crossed off every speedup that carries a price, fast mode included. That list was cut too hard.

In `/claude-api latency-optimize`, a "no extra cost" limit applies to the total cost per task, not to each change. A paid lever may be tried when it is paired with savings that could bring the total back to today's cost or lower, such as a smaller model or fewer output tokens. Shorter workout plans, for example, might offset a paid speedup.

The pairing has to prove itself. It counts only if its measured total stays within the limit and the project's eval shows that quality holds. Only the most promising pairings are tried, inside the approved testing budget. A lever that doesn't qualify is described with its price.